**My wrapper looked for `--append-system-prompt` in its arguments, but now I see a file path instead. What changed, and what should I do with it?**

Runners on Claude Code v2.1.281 or later deliver prompts as files. In self-hosted environments (public beta, Team and Enterprise plans), the runner writes the system prompt and appended system prompt from Anthropic's control plane into the session's config directory, `CLAUDE_CONFIG_DIR`, and passes `--system-prompt-file <path>` or `--append-system-prompt-file <path>`. Before v2.1.281, it passed `--system-prompt <text>` and `--append-system-prompt <text>` inline. Your wrapper script or `command` hook should forward the flags without dropping or rewriting them:

```bash
exec "$CLAUDE_RUNNER_CLAUDE_BIN" "$@"
```

A session that loses a prompt file flag runs without the instructions the control plane sent for it.